**`protocol_template` and `template_source`**

`protocol_template` and `template_source` are two fields of `waypoints/intervention_metadata.json` in the clinical-trial-protocol skill from Anthropic's life-sciences repository. The first stores the path to the protocol template file, which is either `assets/[name].md` or a path provided by the user. The second holds `"directory"` or `"user_provided"` to indicate where the template came from, and it exists only for logging and debugging.